**Q: Once Claude has made a design, deck, or doc, am I stuck prompting it for every small fix? And how do I get the thing to other people?**

You have two ways to revise and two ways to distribute. Anything made with Claude Design (visuals, mockups, prototypes, one-pagers), Claude Slides (presentations), or Claude Docs (documents written with Claude and your team in real time) can be edited by you directly, or you can tell Claude what to change. When it's ready, share it by link or export it. Claude Slides exports to PowerPoint or PDF.

You ask for these in the unified Claude experience, where chat and Claude Cowork share one conversation. It's on Pro, Max, and Ultra plans, plus Team and Enterprise plans with **Chat and Cowork unified** turned on.